To see how Claude reasoned about a tool result, check the response to the Messages API request that delivered the result, since that response may open with thinking about it. Do the same for every response in the tool loop, looking at its thinking blocks. The setting that makes this interleaved thinking readable is `display` with the value `"summarized"`, passed alongside adaptive thinking. In Python:

```python
thinking={"type": "adaptive", "display": "summarized"}
```